**Q: I clicked "always allow" on a site that the Claude Code sandbox had blocked, and I want to take it back. I assume I delete the rule and then restart?**

You can skip the restart in a foreground session. Claude Code 2.1.353 (December 18, 2026) changed a sandbox site's "always allow" so that it ends as soon as you delete its rule. Open the permissions command and remove the rule for that site:

```
/permissions
```

Once the rule is gone, the site's "always allow" is over. The immediate, no-restart behavior was announced for foreground sessions only, so don't count on it for a session that is running in the background.